Which credentials flow an app needs depends on which Zoom module it uses. User OAuth or S2S (server-to-server) OAuth applies to five modules: Team Chat, Meetings, Phone, Accounts and Users. JWT auth applies to Video SDK, for calls to the Video SDK API, while Client Credentials is the model for Chatbot. This per-module mapping is how authentication is chosen in Zoom Rivet, as set out in the Zoom plugin's rivet-sdk skill.